**Giving a whole group one monthly budget**

An administrator who wants a group to share a single monthly amount on a Claude apps gateway will not get that from an ordinary spend cap with an `rbac_group` or `organization` scope. Such caps are inherited seat by seat, so every member gets the full amount as a personal ceiling. The feature for one monthly budget across the group is the pooled budget, and every gateway replica needs to run v2.1.316 or later to support it.